A visual organizer on a below-level math worksheet has to match the concept being taught. An area model or array goes with area and multiplication structure, and a number line goes with fractions treated as quantities. Ratio, rate and multiplicative reasoning call for a double number line or a ratio table, while additive and part-whole reasoning call for a tape diagram or part-whole diagram. Claude finds these pairings in the table headed "Concept → primary visual model", in the math reference of Anthropic's `k12-lesson-differentiation` skill.